**Scores on our long-running agent slipped after I added a turn-2 prompt to consult the advisor. Coincidence?**

Possibly not, so check when your executor used to make its first advisor call. With the advisor tool (beta), the executor is the model doing the task and the advisor is the stronger model it consults. In Anthropic's tests, on workloads where the first call normally came at turn 7 or later, a nudge at turn 2 correlated with a drop of 3 to 4 percentage points in task performance. A reminder can trigger a consult before the executor has read the problem or gathered context, and that call can displace a better-timed one. If your executor calls reliably, typically from turn N, move the nudge to a turn greater than N.